A procurement analyst at a consulting firm had been asked whether the firm's AI subscription now included a released way to label work with its internal billing codes. She needed a clear answer on release status and on which kind of account qualified.

Anthropic's Claude changelog gave her both. It announced that Project tags became generally available for eligible Claude Enterprise organizations. The entry lists the product as Claude and the account type as Enterprise. Project tags lets people attach codes their organization already uses to projects, chats, and sessions, and then see most of that spend by tag.

Her note back to her manager kept the condition intact: according to Anthropic, Project tags is generally available, and it is for Claude Enterprise organizations that are eligible.